Mei deployed a list of permitted plugin catalogs to every laptop in her robotics lab. The next morning a new hire opened Claude Code and found none of those catalogs set up. Mei had expected them to be ready to use.

Her list was `strictKnownMarketplaces`, a managed-only setting that works as a policy gate. It controls which marketplace sources users may add, but it registers nothing. To restrict and pre-register in one file, she combines it with `extraKnownMarketplaces` in the same `managed-settings.json`: the allowlist sets the limits, and `extraKnownMarketplaces` registers the marketplaces.

```json
{
  "strictKnownMarketplaces": [
    { "source": "github", "repo": "acme-corp/approved-plugins" }
  ]
}
```

Mei may also meet this key written as `allowedMarketplaces`. That name is an alias for `strictKnownMarketplaces`, and whether it is accepted depends on the Claude Code version.